**Starting every cloud thread with the same code**

To have each cloud thread in a Claude Code project begin with a codebase already cloned and its `CLAUDE.md` instructions loaded, add that repository to the project itself. The effect is unconditional: a thread whose task never touches the repository still clones it. Choose the repository while creating the project in the **New project** dialog, set it later under **Project settings > Environment**, or ask Claude in the conversation to add it to the project. This is part of Projects, a public beta feature for Pro, Max, Ultra, Team, and Enterprise plans.